**Auto mode and `git status` in Claude Code 2.1.329**

Auto mode, a permission mode in Claude Code, was changed in version 2.1.329 (November 19, 2026) to run `git status` less often. The aim was for most requests to wait less in large repositories. The change came with a side effect: a git command that discards changes may be blocked until the working tree is checked.